**`/permissions` in Claude Code**

`/permissions` manages the allow, ask, and deny rules that govern tool permissions in Claude Code. It opens an interactive dialog in which you can view rules by scope, add new rules, remove existing ones, and manage working directories. The alias `/allowed-tools` runs the same command. The desktop app is the exception: there, you edit your settings files instead of using this dialog.